**`agent.spawn` before Claude Code v2.1.299**

`agent.spawn` is the event that a Claude Code mod hooks to act before a subagent or agent team teammate starts. Before Claude Code v2.1.299, that hook didn't run when a subagent resumed, meaning when one that had finished or stopped ran again. A mod on those versions refuses the `SendMessage` calls that resume a subagent by matching the `SendMessage` tool in a `tool.call` hook.